# Handoff note: adding write actions to a read-only Claude Enterprise admin bot

The bot currently authenticates with a Compliance Access Key holding `read:compliance_org_data`, and it reports on plugins and connector requests. Two features are planned, and neither can run on that key.

**Feature 1: approve or deny connector requests.** A connector request is a member's ask to have a connector enabled, and a block stops a connector from being requested. Approving, denying, setting a block and removing a block are all outside a Compliance Access Key's reach. They need an Enterprise Admin API key with the write scope for connector requests. They go through the Admin API's Connectors API, which is in beta for Claude Enterprise and unavailable with HIPAA readiness enabled.

**Feature 2: maintain plugins.** Creating, changing or deleting a plugin requires an Enterprise Admin API key with `write:plugins`. So does changing a plugin's installation settings or a marketplace's settings.

**Checking feature 1 in the Activity Feed.** Connector request writes are recorded in the key's organization, and the key appears as an `api_actor`. Expect these activities:

- After an approval by the key: `admin_connector_request_resolved` with `decision` of `approved`, and `mcp_server_created` when the approval adds the connector.
- After a denial by the key: `admin_connector_request_resolved` with `decision` of `dismissed`. An owner's denial records the same decision.
- On either decision: `resolved_count`, the number of waiting members who got their answer.

An owner who approves in claude.ai does so by adding the connector, and that normally leaves only `mcp_server_created`.

A write that changes nothing leaves no activity, and the bot's connector reads leave none either. The test harness needs `read:compliance_activities` or `read:org_audit` to read the feed at all.